**Questions developers ask before starting on the browser and computer toolsets**

*What are these toolsets?*
They are classes in the Python and TypeScript SDKs that connect Claude to a browser or a desktop that you supply. The browser toolset serves the browser use tool, and the computer toolset serves the computer use tool.

*How do the two underlying tools differ?*
The computer use tool consists of 17 tools. It operates on coordinates and is subject to image limits. The browser use tool is organized as member tools and has a `browser_state` block. Each of the two comes with its own security considerations, so reading about one doesn't cover the other.

*Can my Managed Agents agent use them?*
No. The toolsets aren't available in Managed Agents. Wherever they are offered, you reach them through the Messages API, and their status there is beta.

*Which platforms offer them?*
You can use them on the Claude API, Amazon Bedrock, Claude Platform on AWS, Claude Models on Google Cloud in its Anthropic managed and Google managed forms, and Microsoft Foundry, hosted on Anthropic or hosted on Azure.

*Will any Claude model do?*
Only select models are supported, and the selection changes with the platform. Confirm the pair of model and platform rather than either one alone.

*We standardize on Haiku. Which version qualifies?*
Claude Haiku 5.5 is the one Haiku model that the toolsets support. It is listed, in beta through the Messages API, on every platform named above, so a move between those platforms doesn't force a Haiku 5.5 agent onto another model.